Advancing on the technical side of the Model Context Protocol (MCP) project does not require serving as a moderator first, although having moderated is valued for a move into any role, especially one where community judgment matters. A Maintainer or Member can also moderate without giving up the other role. For these reasons the MCP Contributor Ladder, SEP-2148 from 2026-01-15, calls Community Moderator a parallel track. That proposal is Final and is kept as a historical record.